A script at a farm-equipment dealer links Claude workspaces to the company's Amazon S3 bucket. One night it fails, and its log contains only "request refused," because the developer's C# error handler replaced the SDK's error text with a fixed string. She has nothing to diagnose.

The detail she needs was in the text that she discarded. The script uses the Admin API for customer-owned storage, part of Enterprise Frontier Safeguards (EFS, in beta). When the API refuses one of these requests, the C# SDK call fails with an error whose text holds the whole response body. The field to look for in that body is `error.details.error_code`.

Her fix is to log the full error text. The Python and TypeScript SDKs fail in the same manner. With the `ant` CLI, a refused request prints the whole response body, and `error.details.error_code` can be read from that output.